Three things justify configuring more than an address and a credential when Claude Code runs through an organization's LLM gateway, the proxy in front of the model provider: an administrator tells you to, the network's rules on outbound traffic require it, or troubleshooting a gateway error points to it. Without one of those reasons, leave the additional options unset. Those options are `ANTHROPIC_CUSTOM_HEADERS` for extra headers, `CLAUDE_CODE_ENABLE_GATEWAY_MODEL_DISCOVERY` for listing gateway models, `apiKeyHelper` for fetching credentials by command, and `CLAUDE_CODE_DISABLE_NONESSENTIAL_TRAFFIC` for stopping nonessential traffic.